**I'm new to the Stytch plugin for Claude. I assume that it can make a new project for me as well as show the ones I have. Is that right?**

Yes. The Stytch MCP Server, which the Stytch plugin in the Claude marketplace provides so that AI assistants can manage a Stytch Project programmatically, has two tools for projects themselves. `createProject` makes a new project, and `listProjects` lists projects. Those two are the only project-level tools in its tool list, which includes none named for updating or deleting a project. The remaining tools work on things such as Redirect URLs, Email Templates, public tokens and secrets.